**How to let several teams own parts of a Claude Code managed policy**

Managed settings are the settings an organization deploys to every developer's machine for Claude Code. When a security team and a platform team each own part of a file-based policy, they don't have to edit one shared `managed-settings.json`.

1. Create a `managed-settings.d/` directory beside `managed-settings.json` in the system directory: `/Library/Application Support/ClaudeCode/` on macOS, `/etc/claude-code/` on Linux and WSL, or `C:\Program Files\ClaudeCode\` on Windows.
2. Give each team its own file, with a numeric prefix in the name:

```text
/etc/claude-code/
  managed-settings.json
  managed-settings.d/
    10-telemetry.json
    20-security.json
```

3. Choose the prefixes deliberately. Claude Code starts from `managed-settings.json` and then merges each `*.json` file in the directory alphabetically, so `20-security.json` comes after `10-telemetry.json`. Hidden files and files whose names don't end in `.json` are skipped.
4. Let teams share lists and blocks where they need to. If two files both set `permissions.deny` or `sandbox.network.allowedDomains`, Claude Code joins the lists and drops duplicates. If both set a nested block such as `env` or `sandbox`, it merges the blocks key by key and applies the same merge rules to each key inside.

All of these files together count as one managed source, and that source ranks third of four. Remote settings come first, whether claude.ai delivers them as server-managed settings or a Claude apps gateway does. MDM or OS-level policy, meaning the macOS plist or the HKLM registry key, comes second. The HKCU registry ranks last. Because Claude Code by default selects one source by rank, run `/status` on a test machine to confirm that the files are the source in use.